The line `messages.append({"role": "user", "content": tool_results})` closes each tool-use turn in the Python conversation loop of the Claude Cookbook recipe "Tool search with embeddings" (November 24, 2025). While the loop walks through Claude's response, it collects one `tool_result` block per tool call in the list `tool_results`. A block holds either the tool references produced for a `tool_search` call or the output of an executed tool. The whole list then goes back to Claude as a single user message, provided that it is not empty.

```python
# Add tool results to messages
if tool_results:
    messages.append({"role": "user", "content": tool_results})
```